# Choosing between the 5-minute and 1-hour prompt cache on the Claude API

Prompt caching in the Claude Messages API lets a request resume from a stored prompt prefix. Each cache entry has a time to live (TTL). The default is 5 minutes, and a 1-hour duration is offered at additional cost on every platform that supports prompt caching. You request the longer duration by adding `ttl` to `cache_control`:

```json
"cache_control": {
  "type": "ephemeral",
  "ttl": "1h"
}
```

The choice depends mostly on the gap between requests that share the prefix.

| Situation | Choose | Reason |
|---|---|---|
| A system prompt goes out more often than every 5 minutes | 5-minute | The entry keeps refreshing at no additional charge |
| An agentic side-agent takes longer than 5 minutes | 1-hour | The prompt is reused less often than every 5 minutes but more often than hourly |
| A long chat where the user may not reply within 5 minutes | 1-hour | The stored conversation outlasts the pause |
| Latency matters and follow-ups may come after 5 minutes | 1-hour | The late follow-up can still hit the cache |
| You want better rate limit utilization | 1-hour | Cache hits are not deducted against your rate limit |

**Is the 1-hour cache faster?** No. Both durations behave the same with respect to latency, and with either one you generally see improved time-to-first-token for long documents. The 1-hour option changes how long an entry stays available, not how quickly a hit is served.

**Does steady traffic gain from the longer TTL?** A prompt used at a regular cadence inside the 5-minute window should stay on the 5-minute cache. Its own traffic already renews the entry for free.